`user.tool_confirmation`, the Claude Managed Agents event that allows or denies a paused tool call, is not sufficient evidence of consent when scripts can reach an API key, a Claude API access token or a self-hosted worker's cloud credentials. Removing that access is the first choice. Where it cannot be removed, the client stores its user's answer before sending the event. It then executes an `ask` call, meaning one that needs approval, only if the stored answer is allow.